A subtask, in Anthropic's orchestration mode example for the Claude API (Python SDK, `claude-opus-5-6`), is one prompt that the custom `Workflow` tool runs as a parallel agent. The tool's description sets both its scope and the expected count:

```python
"Granularity: scope each subtask to a distinct concern, component, or question rather "
"than per line or per file section. Scale the count to what the user asked for: a "
"focused review of a module of a few hundred lines rarely needs more than about ten "
"subtasks; a broad audit of a large codebase can justify more.\n\n"
```

Ten is a rough guide for focused reviews, not a cap on broad audits.